**A final `refusal` after a `fallbacks` chain**

`refusal` is the `stop_reason` value that the Claude API returns when a request is declined for safety reasons. Its meaning widens once a request carries the beta server-side `fallbacks` parameter, which re-runs a declined request on another model within the same call. On the final response, the value then reports that the whole chain refused: the requested model and each fallback model.

```python
response = client.beta.messages.create(
    model="claude-fable-5-2",
    max_tokens=16000,
    betas=["server-side-fallback-2026-07-01"],
    fallbacks=[{"model": "claude-opus-4-8"}],
    messages=[{"role": "user", "content": "..."}],
)
if response.stop_reason == "refusal":
    print("claude-fable-5-2 and claude-opus-4-8 both refused")
```

The example uses the Anthropic Python SDK.